To find out where a federation rule applies when it uses `applies_to_all_workspaces` or a legacy single `workspace_id`, inspect those fields on the rule itself. The Claude API call `GET /v1/organizations/federation_rules/{federation_rule_id}/workspaces` will not answer that question alone. Called List Federation Rule Workspaces, it is limited to enablements that were made explicitly for individual workspaces, so its output can be an incomplete picture for such rules.